**Q: A DPA is a DPA, so I assume Anthropic's privacy-legal dpa-review skill treats customer and vendor agreements about the same. Right?**

That assumption is mistaken. The dpa-review skill in the claude-for-legal repository says Data Processing Agreements (DPAs) come in two flavors and that the review is nearly opposite for each. When a customer sends its DPA, the organization is defending its operational flexibility. When the organization sends a DPA to a vendor, it is protecting its own data and its customers' data. What the two reviews share is the playbook: both read from the same `~/.claude/plugins/config/claude-for-legal/privacy-legal/CLAUDE.md` file, but from opposite rows.